**If I move from Claude Sonnet 5.5 to Claude Sonnet 5.6, do the rates go up? What differs on the spec sheet?**

Base rates stay the same: both models charge $2 per million input tokens and $10 per million output tokens. The 1M-token context window and 128K max output carry over too.

Three specs change:

| | Claude Sonnet 5.5 | Claude Sonnet 5.6 |
| :---- | :---- | :---- |
| Thinking | Adaptive | Adaptive (always on) |
| Default effort | `high` | `medium` |
| Knowledge cutoff | Jun 2026 | Oct 2026 |

Adaptive thinking lets the model decide how much to think, and the effort parameter steers it. Only Claude Sonnet 5.6 is marked always on. If your Claude API requests never set effort, they go from `high` to `medium` when you switch models.